**How to run /financial-statements and read the result**

The `/financial-statements` skill belongs to Anthropic's finance plugin, which is designed primarily for Cowork and also works in Claude Code. It takes a period type and a period:

```
/financial-statements quarterly 2024-Q4
```

**1. Read the comparisons.** For each income statement line, the skill has Claude compute a dollar variance (current minus prior period, or current minus budget) and a percentage variance, (Current - Prior) / |Prior| x 100. In this variance analysis, movements in margins and ratios are given in basis points, with 1 bp equal to 0.01%.

**2. Check the key metrics summary.** The template has six rows: revenue growth, gross margin, operating margin, net margin, OpEx (operating expenses) as a percentage of revenue, and effective tax rate. Every row except revenue growth shows a current value, a prior value and the change in percentage points (pp).

**3. Work through the material variance listing.** Each row gives the line item, the variance in dollars, the variance in percent, the direction, a preliminary driver if known, and an action. The skill recognizes seven driver categories: volume/quantity, rate/price, mix, new/discontinued items, one-time/non-recurring items, timing, and currency, which is the impact of FX rate changes on translated results.

**4. Follow up.** Besides the formatted income statement with comparisons, the key metrics summary and the variance listing with investigation flags, the skill's output includes suggested follow-up questions for variances that remain unexplained. It also includes an offer to drill into any specific variance with `/flux`.

**5. Arrange a review.** The skill does not provide financial advice. Qualified financial professionals should review the statements before they are used in reporting or filings.